The memory tool on Claude Platform uses client-side memory storage. Claude only requests operations on memory files, and the developer's application runs them against storage in its own infrastructure, then returns each result in a `tool_result` block. As a consequence, the developer controls data retention for the memory files, along with where and how the data is stored.